**Design Note: Constraints on a Claude API Client in the Claude 3 Era**

This note records four behaviors that shaped a client for the Claude API, as they appeared in the evaluation of the Claude Cookbook's Retrieval Augmented Generation guide, published July 2, 2024. They describe Claude 3-era models and documentation.

**Image input.** The API accepted up to 20 images in one request. The claude.ai interface had a lower cap of 5 images per turn. A task involving twelve images therefore fit in a single API request but exceeded what one turn on claude.ai allowed.

**Steering the start of a reply.** A caller could pre-fill Claude's response, which means supplying the opening of the reply. The mechanism was a message with the assistant role whose `content` parameter held that opening text.

**Handling streamed deltas.** A delta is a streamed fragment of a content block, and the client needs separate handling for two kinds. Text deltas are simple text updates. Deltas for `tool_use` blocks carry partial JSON strings for the `input` field. The model emits one complete key-value pair at a time for tool input, so there may be delays between these events. The client is designed to expect such gaps during tool calls.

**Recovering from truncation.** A response can hit the `max_tokens` limit in the middle of a tool use block and leave that block incomplete. The remedy is to retry the request with a higher `max_tokens` value, so the client keeps that value adjustable for each request.